**Decision guide: does "Picking the right model" match the question you have?**

Code with Claude lists a session called "Picking the right model" on claude.com, at claude.com/code-with-claude/session/sf-picking-the-right-model. The questions below compare a reader's situation with what the listing says the session covers.

**Do you have a specific task in mind for a model?** The session's description centers on "your use case." According to the listing, models are tested and compared against the work that you need done.

**Are you weighing more than one model?** Comparing models is one of the two activities that the description names. Testing them is the other.

**Do you want practical methods?** The listing calls the material "hands-on techniques."

**Will you face the choice again?** A new model release reopens the question of which model to use. The session's stated goal is that you can "make a confident call each time a new release ships."

Someone who answers yes to these questions has the problem that the listing describes: choosing a model for a particular use case, by testing and comparison, and making that choice with confidence whenever another release comes out.